Release engineer Dmitri copies a `claude` command from a colleague's notes, appends `-p` so that it runs unattended in his script, and gets an error instead of an answer. The error names two options that conflict.

In Claude Code, `-p` (or `--print`) runs a command non-interactively, but not every CLI option combines with it. Claude Code rejects `--bg` alongside `-p`. It also rejects `--cloud` when `--cloud` comes with a task description. In both cases the error names the conflict, which tells Dmitri which option to remove.

One `--cloud` combination does work. When `--cloud` is given a session ID and used with `-p`, Claude Code queues a message into that cloud session and then exits. Dmitri can use that form when his script needs to send a message to an existing cloud session.